When you want Claude to work on live websites with you, reading pages, clicking, and moving from site to site, the tool for the job is the browser extension called Claude in Chrome. People on paid plans can start these browser tasks through Claude Code, through Claude Cowork, or in Chrome's side panel. Letting Claude act on sites for you remains risky even with Anthropic's safety classifiers in place, which is why Anthropic asks users to read "Use Claude in Chrome safely" first.